The reference custom tool loop, given for Python and TypeScript, is the starting point for a Claude Managed Agents client that real users depend on whenever the SDK session tool runner doesn't fit. The runner, which executes custom tool calls for you, fits only if no call needs approval. Build on the loop when a tool's policy is `auto` or `always_ask`, when calls outlast the runner's 325 seconds (adjustable in Go through `ToolTimeout`), or when the language isn't Python, TypeScript or Go. A session that starts workflow runs needs a loop that follows runs.